A help-desk technician at an engineering company pulls the record of an MCP server and sees `"enabled": false`. She wants to know what makes that value false, so that she can explain it to the team that asked.

The record is a `BetaConnector` object, returned by the Claude API's Get Connector endpoint (`GET /v1/organizations/connectors/{connector_id}`) for a remote MCP server the organization has added. In it, `enabled` is false exactly when `tool_policies` has a `*` entry of `blocked`. The two always agree: a false value means that entry is present, and without such an entry `enabled` is true. She can confirm the cause by looking through `tool_policies` for it.

The request needs the header `anthropic-beta: ce-connectors-2026-09-16`. The Connectors API is in beta for Claude Enterprise organizations only, excluding Claude Platform (Claude Console) organizations and those with HIPAA readiness enabled.